**Finder approval in Claude Code computer use**

Approving Finder lets Claude click the desktop, the Dock, or a Finder window while using computer use, the screen control feature of the Claude Code CLI on macOS 14 or later. Finder has broad reach, so the terminal approval prompt warns: "Can open, change, or delete any file, and run apps and scripts". The feature is available for Pro, Max, and Ultra plans and is in public beta for Team and Enterprise.